**Q: Two MCP authorization extensions in one implementation: allowed, or do I pick one?**

You can use both. Authorization extensions, which add further authorization mechanisms to the core Model Context Protocol (MCP), are composable according to the MCP authorization specification, version 2026-07-28. Composable means that the extensions are modular and designed to work together without conflicts, so a single implementation can adopt multiple extensions simultaneously.

Adopting any of them remains optional, and each one adds capabilities without modifying or breaking core protocol functionality. To see which extensions are available to combine, look at the MCP Authorization Extensions repository at https://github.com/modelcontextprotocol/ext-auth.